A karaoke chain has one path from Claude to its song catalog and another to its room bookings. After a secrets shuffle, the catalog side stops authenticating, and the engineer wonders which failures a fresh credential would cure.

Each path is a Claude Enterprise MCP tunnel, and its tunnel client uses a connect token. Replacing that token fixes two errors in the client's log:

- **`HTTP 401 Unauthorized`:** look at the token's status on the tunnel's page, then replace it.
- **`invalid credential`**, when the cause is a connect token that belongs to another tunnel.

In the second case, cleanup needs care. If the catalog install was holding the booking tunnel's token, that token is listed on the booking tunnel's page. Revoke it only if no install of the booking tunnel uses it.